**Troubleshooting: PDF extraction with Claude Haiku 5.5 sub-agents**

These checks apply to Python code adapted from the Claude Cookbook recipe "Using Haiku as a sub-agent" (March 13, 2024), in which each Claude API call to `claude-haiku-5-5` reads one quarterly Apple earnings PDF as page images.

**You are unsure whether the page images are packaged correctly.** Compare each content block with the recipe's form. The outer type is `image`, and the encoded PNG string goes in `data` inside `source`:

```python
{"type": "image", "source": {"type": "base64", "media_type": "image/png", "data": base64_encoded_png}}
```

**You have a response object but need a string.** The reply arrives as blocks in `response.content`. The recipe keeps those of type `text` and concatenates them:

```python
"".join(block.text for block in response.content if block.type == "text")
```

**The combined output carries the wrong quarter label.** The recipe merges results into one string, each inside tags such as `<info quarter="Q4">...</info>`. The attribute is parsed from the file name, not from the model's answer. With `info` as a tuple of extracted text and PDF path, the expression is:

```python
info[1].split("/")[-1].split("_")[1]
```

It returns `Q4` for `FY23_Q4_Consolidated_Financial_Statements.pdf`. A name whose second underscore-separated piece is something else produces that piece as the label.

**A requested field comes back marked as missing.** Check whether the PDF contains it. In the recipe's sample run, Claude Haiku 5.5 read the Q4 FY23 statement images and reported that the filing or release date was not explicitly stated in the pages it received. The same answer still contained Markdown tables for total net sales, net sales by category, and products versus services. The prompt had told the sub-agent to extract only stated information and not to estimate.